**How to create, test and manage a telemetry destination with the Anthropic Rust SDK**

An organization's telemetry destinations are handled by `client.organization().telemetry_destinations()` in the Anthropic Rust SDK, and the workspaces of a destination by its `workspaces()` sub-resource.

1. **Create the destination.** Call `create(TelemetryDestinationCreateParams)`. It sends `POST /v1/organizations/telemetry_destinations` and returns a `TelemetryDestination`.
2. **Test it.** Call `test(TelemetryDestinationTestParams)`, which sends `POST /v1/organizations/telemetry_destinations/{destination_id}/test` and returns `TelemetryDestinationTestResponse`.
3. **Add a workspace.** Call `workspaces().add(WorkspaceAddParams)`. The request is `POST /v1/organizations/telemetry_destinations/{destination_id}/workspaces/{workspace_id}`, and the return type is `TelemetryDestinationWorkspace`.
4. **Check the destination's workspaces.** `workspaces().list(WorkspaceListParams)` sends `GET /v1/organizations/telemetry_destinations/{destination_id}/workspaces` and returns `Page<TelemetryDestinationWorkspace>`.

In this code, each params variable is a value of the type named in the matching step:

```rust
let destination = client.organization().telemetry_destinations().create(create_params).await;
let test_response = client.organization().telemetry_destinations().test(test_params).await;
let workspace = client.organization().telemetry_destinations().workspaces().add(add_params).await;
```

To read one destination later, use `retrieve(TelemetryDestinationRetrieveParams)`, a `GET` on `/v1/organizations/telemetry_destinations/{destination_id}`. To change it, use `update(TelemetryDestinationUpdateParams)`, a `POST` on that path. Each returns `TelemetryDestination`. For the collection, `list(TelemetryDestinationListParams)` sends `GET /v1/organizations/telemetry_destinations` and returns `Page<TelemetryDestination>`.

There are two removal methods, and they act on different things. `workspaces().remove(WorkspaceRemoveParams)` sends `DELETE` to the path that `add` uses and returns `DeletedTelemetryDestinationWorkspace`. `delete(TelemetryDestinationDeleteParams)` removes the destination itself by sending `DELETE /v1/organizations/telemetry_destinations/{destination_id}`, and it returns `DeletedTelemetryDestination`.